**Where a tool's argument specifications go on Amazon Bedrock**

After a developer has worked out detailed specifications for a function's arguments, those specifications need a place in the tool's final schema for Claude on Amazon Bedrock. They belong under `inputSchema`. That entry sits beside two others, the tool's `name` and its `description`, and all three are enclosed in one structure called `toolSpec`. This Python outline, with contents left as placeholders, shows the nesting for a function named `process_data`.

```python
{
    "toolSpec": {
        "name": "process_data",
        "description": "...",
        "inputSchema": ...,  # detailed argument specifications
    }
}
```